**Since `output_format` was removed in `anthropic` Python 1.x, I assume I have to hand-build `output_config` dicts for all my Pydantic models now?**

Only the raw-dict form of `output_format` went away. Passing a type, such as a Pydantic model class, to the `parse()` helper still works, and it is usually the better route:

```python
client.beta.messages.parse(..., output_format=Order)
```

The hand-built alternative on `client.beta.messages.create()` is valid but wordier:

```python
client.beta.messages.create(..., output_config={"format": {"type": "json_schema", "schema": Order.model_json_schema()}})
```

To sort existing calls, look at the value. A dict literal like `{"type": "json_schema", ...}` must migrate, either into `output_config` or, when a model such as `Order` defines the shape, to `parse()`. A class name passed to `parse()` stays as it is.